**Doing other work while a reconciliation runs**

Andre, operations lead at a courier company, started a bank reconciliation in Claude Cowork and is now watching the screen in case Claude needs something from him. Meanwhile a second job, summarizing some vendor documents, is waiting.

He doesn't have to sit with the first task. In Cowork, the workspace in Claude, a user can open a new session from the sidebar and do other work there while the reconciliation continues.

The sidebar also tells him when to come back: a grey dot appears there when the running task needs attention. So Andre opens a new session from the sidebar, starts on the vendor documents, and glances over now and then. When the grey dot shows, he returns to the reconciliation session to see what it needs.